Areas where deep reasoning matters most were named as the place for Claude's role to grow on a legal AI platform, and the growing interplay between models and agents drew particular interest. Both points come from the forward-looking part of Anthropic's case study on Harvey, which cited Harvey's agent-guided Workflows product as an example of where that interplay appears.